A solo developer runs a food-truck locator and is about to let Claude look up today's truck positions on her server. A friend warns her that she must "add Anthropic's addresses somewhere" first, but her server has no firewall rule or allowlist that filters callers by address.

She has nothing to add. Anthropic publishes fixed outbound IP addresses, the ones from which it sends requests to customer systems, such as tool calls to an MCP server (a server that offers tools to Claude). Those ranges matter only when a firewall or IP allowlist restricts connections from Anthropic services, such as MCP connectors. A network with no such restriction needs no change.

Should she later limit who can connect, she would then allow `160.79.104.0/21` and `153.61.208.0/20`. All Anthropic customers share those ranges, so they shouldn't be her only access control.